**Q: Can one Claude Code slash command kick off several checks at the same time instead of running them one after another?**

The advanced-workflows reference in the command-development skill, part of the plugin-dev plugin in Anthropic's claude-plugins-official repository, has a template for this called the Parallel Execution Pattern. A single command coordinates multiple simultaneous operations. The example is a comprehensive validation command with this frontmatter:

```markdown
---
description: Run comprehensive validation
allowed-tools: Bash(*), Read
---
```

Its body starts four jobs in parallel: code quality checks, security scanning, a dependency audit and performance profiling. It then polls each process and reports progress. Once everything finishes, it gives a summary with one status line per check, such as `Quality: PASS (0 issues)`, and follows that with the collated results from all checks.